Two pieces of information tell the Claude API which vault credential to archive: the vault the credential sits in and the credential itself. The beta Archive a Credential endpoint reads both from the URL path as strings. The containing vault's identifier goes in the parameter named `vault_id`, right after `/v1/vaults/`. The unique identifier of the credential being archived goes in `credential_id`, between `/credentials/` and `/archive`. The resulting request is `POST /v1/vaults/{vault_id}/credentials/{credential_id}/archive`.